**Workspace value versus channel value: which one wins?**

*Q: If I change a Claude Tag setting on a Slack workspace, does it overwrite every channel?*

It doesn't overwrite them. With the Claude Tag API (beta, Claude Enterprise organizations only), a setting changed on a workspace applies in every channel that doesn't set its own value. A channel that has chosen its own model, for instance, keeps that choice when the workspace's model changes.

Instructions work differently. A channel adds its own instructions to the workspace's rather than substituting for them. If the workspace tells Claude to keep replies short and a channel tells it to link related tickets, both sets of instructions apply in that channel.